Server time matters when generating Zoom Meeting SDK signatures, so a developer should allow for clock skew, where the server's clock drifts from the correct time. The Zoom plugin, a partner-built Claude plugin for Zoom integrations, makes this the fourth rule of its Meeting SDK Signature Playbook. That rule also asks for reasonable values in two particular payload fields, `iat` and `exp`.